`programs`, `enforcement_status` and `enforcement_actions` are Claude API user profile fields that Anthropic sets itself, so they stay out of your create request. `programs` holds the end customer's status in each Anthropic program that the API reports, such as the Cyber Verification Program, and attribution doesn't use it. The two enforcement fields show restrictions or bans that Anthropic has open on the profile. An excerpt from a newly created profile:

```json
{
  "programs": {
    "cyber": null
  },
  "enforcement_status": "unrestricted",
  "enforcement_actions": []
}
```